**Streaming tool use in the Claude API: `content_block_delta` and `content_block_stop`**

`content_block_delta` events carry a streamed tool use content block in the Claude API as partial JSON strings, according to the evaluation set of the Claude Cookbook RAG guide (July 2, 2024). The client collects these strings as they come. Parsing waits until a `content_block_stop` event arrives, when the JSON is complete, and it can be done with Pydantic or with the SDK helpers. In plain Python, the accumulation looks like this:

```python
fragments = []

def on_partial(partial_json):   # each content_block_delta
    fragments.append(partial_json)

def on_stop():                  # content_block_stop
    return "".join(fragments)   # complete JSON, ready to parse
```